**List Files on Claude Platform on AWS**

On Claude Platform on AWS, List Files (`GET /v1/files`) is called at the regional host `aws-external-anthropic.$AWS_REGION.api.aws`. The request is signed with AWS SigV4 through curl's `--aws-sigv4` option, with the access key ID and secret access key passed in `--user`. It also carries the session token in `x-amz-security-token` and the workspace ID in `anthropic-workspace-id`.

```bash
curl https://aws-external-anthropic.$AWS_REGION.api.aws/v1/files \
    -H 'anthropic-version: 2026-10-21' \
    --aws-sigv4 "aws:amz:$AWS_REGION:aws-external-anthropic" \
    --user "$AWS_ACCESS_KEY_ID:$AWS_SECRET_ACCESS_KEY" \
    -H "x-amz-security-token: $AWS_SESSION_TOKEN" \
    -H "anthropic-workspace-id: $ANTHROPIC_AWS_WORKSPACE_ID"
```